In a beekeeping co-op's planning spreadsheet, one column is headed "Zero data retention?" and accepts yes or no. The developer has reached the row for the step where Claude turns members' free-text supply orders into fixed fields, and neither answer fits.

That step uses structured outputs, the Claude API feature that makes Claude's response follow a JSON schema sent with the request. Its eligibility for zero data retention (ZDR) is qualified, so the cell needs three statements instead of one word:

- The prompts, here the order text, and Claude's outputs are not stored.
- The JSON schema is cached, for up to 24 hours since its last use.
- Restrictions apply to Covered Models.

The schema is the single item that gets cached. An accurate entry reads "qualified", followed by the schema cache and the Covered Models restriction.